**My Zoom bot needs to act while a meeting is running: use the controls, edit messages, switch a livestream. Which permission covers that?**

Those live-meeting actions fall under the classic OAuth scopes `meeting:write` ("View and manage your meetings") and `meeting:write:admin` ("View and manage all user meetings"). The classic scopes reference in the Zoom plugin for Claude, found at `partner-built/zoom-plugin` in `anthropics/knowledge-work-plugins`, associates these APIs with both:

- Use in-meeting controls
- Update a live meeting message and Delete a live meeting message
- Update a livestream and Update livestream status
- Add a meeting app and Delete a meeting app
- Update participant Real-Time Media Streams (RTMS) app status

Reading livestream information is listed elsewhere: Get livestream details appears under `meeting:read` and `meeting:read:admin`.